Priya maintains a tool that lets Claude operate a desktop inventory program, and she wants the model to plan its steps without running up a large token bill. Anthropic's May 13, 2026 article "Best practices for computer and browser use with Claude" recommends medium effort as the default for the Claude 4.6 models, because it gives the best accuracy-to-cost ratio. Adaptive thinking lets the model decide when and how much to reason, and the effort level controls how deep that reasoning goes. The article's example configuration uses Claude Sonnet 4.6, the beta `computer-use-2025-11-24`, and a 1280 by 720 display:

```python
import anthropic

client = anthropic.Anthropic()

response = client.beta.messages.create(
    model="claude-sonnet-4-6",
    max_tokens=16000,
    betas=["computer-use-2025-11-24"],
    thinking={"type": "adaptive"},
    output_config={"effort": "medium"},
    messages=[...],
    tools=[
        {
            "type": "computer_20251124",
            "name": "computer",
            "display_width_px": 1280,
            "display_height_px": 720,
        }
    ],
)
```

Priya turns on adaptive thinking with `thinking` and sets the effort in `output_config`.